**Pattern checks for memory tool paths**

Pattern checks examine the text of a path that Claude sends through the memory tool before your application acts on it. Three of them help block directory traversal, where a path reaches files outside the memory directory:

* Require the path to begin with `/memories`.
* Refuse paths containing `../`, `..\\` or another traversal pattern.
* Look out for URL-encoded traversal sequences, for example `%2e%2e%2f`.

These sit alongside other safeguards, such as resolving the path to its canonical form and confirming it stays in the memory directory.